**Finding invalid settings files and debugging context in Claude Code**

Someone with an invalid settings file in Claude Code had built-in help for spotting and repairing it from July 11, 2025, the date of version 1.0.51. Self-serve debugging widened on August 4, 2025, when version 1.0.68 brought CLAUDE.md and MCP tool context into the same place. Both improvements were made to one command, `/doctor`.